**`SlashCommand` (TypeScript Agent SDK)**

`SlashCommand` holds information about an available command in the TypeScript Agent SDK. `name`, `description` and `argumentHint` are required, while `aliases` and `builtin` are optional. `builtin` is `true` when the command belongs to Claude Code itself and typing `/name` runs it. The field is absent for commands that a user, project, plugin or MCP server defines, and for a bundled command that one of those replaces by name. It requires Agent SDK v0.3.277 or later.

```typescript
type SlashCommand = {
  name: string;
  description: string;
  argumentHint: string;
  aliases?: string[];
  builtin?: boolean;
};
```